# Work across M365 apps and `.pptx` attachments

Work across M365 apps is the capability through which Claude for Outlook shares context with Claude for Excel, PowerPoint, and Word, so that one conversation spans the user's open Office apps. It is the route for `.pptx` attachments: the user opens the deck in PowerPoint with the email thread loaded as context. Attachments in `.docx` and `.xlsx` format differ, since Claude reads those inline on the open email. Claude for Outlook is generally available on Pro, Max, Team, and Enterprise plans and through third-party platforms, and it is not on the Free plan.